**Where each part of a prompt goes when counting tokens with the Claude API**

To count tokens through `POST /v1/messages/count_tokens`, a developer places each piece of the request in its own body field. The conversation goes in `messages` as an array of MessageParam, and the model's name goes in `model`. Everything else is optional. A system prompt uses `system`, tool definitions use `tools`, and the rule for using those tools uses `tool_choice`. Thinking is configured with `thinking`, inference speed with `speed`, the automatic cache marker with `cache_control`, and output options such as the output format with `output_config`.